**Claude Desktop prompts at each launch or quits when a prompt is dismissed**

Typing the Claude for Government bootstrap address into Claude Desktop, or setting it for one user in a place such as `HKEY_CURRENT_USER`, leaves the app waiting for that user's approval. Until the user clicks **Allow**, a window can come up after sign-in or on each start, and dismissing it can close the app. An address outside the agency's host is a sign to inspect the bootstrap address set on that device. The window is titled **Apply settings from your organization?**